**`form-action`: two origins to allow for Claude connector sign-up**

When your Content Security Policy includes `form-action`, that directive can block the redirect that follows a form post during sign-up from your connector, Claude's beta flow behind **Continue with Claude**. The symptom is a browser that stays on your page. Add two entries to the directive: `https://auth.claude.com` and the origin of Claude's `redirect_uri`.